**Someone handed me a "Bedrock API key." I thought Claude Code only worked with normal AWS credentials like profiles and access keys. Where does this key go?**

Claude Code accepts it. An Amazon Bedrock API key is a bearer token, valid only for Amazon Bedrock, that authenticates your requests instead of AWS credentials. Put it in the `AWS_BEARER_TOKEN_BEDROCK` environment variable.

Bash or Zsh:

```bash
export AWS_BEARER_TOKEN_BEDROCK=your-bedrock-api-key
```

PowerShell:

```powershell
$env:AWS_BEARER_TOKEN_BEDROCK = "your-bedrock-api-key"
```

With that variable set, Claude Code authenticates with the key, which doesn't go through the AWS credential provider chain.